`fastModePerSessionOptIn` is a Claude Code setting that makes every session start with fast mode off. Set it to `true` in any settings file, and users then enable fast mode with `/fast` in each session.

```json
{
  "fastModePerSessionOptIn": true
}
```

A stricter rule applies when managed settings set the key. In that case `/fast on` works only in an interactive terminal session. Everywhere else, including non-interactive mode, the VS Code extension and cloud sessions, it is refused with a message that the organization has disabled fast mode.